# Quick reference card: what to do after `message_delta`

**Scope:** streamed requests with Resumable Messages enabled, a beta feature of Claude Platform (header `resumption-2026-10-08`).

**Where the verdict arrives.** When a stream pauses inside a text block, the last four events are `content_block_delta`, `content_block_stop` with `"incomplete": true`, `message_delta` and `message_stop`. The third of them carries both the stop reason and the token:

```json
{"type": "message_delta", "delta": {"stop_reason": "max_tokens", "stop_sequence": null, "stop_details": {"type": "max_tokens", "resumption": {"type": "available", "token": "..."}}}, "usage": {"output_tokens": 32768}}
```

**Step 1: read the resumption type.** A type of `available` comes with a token, and the turn can be resumed. Anything else is not that signal, including `unavailable`, the refusal-time `available_on_other_model`, and types that may be introduced later.

**Step 2: with no `available` token, branch on `stop_reason`.**

| `stop_reason` | Meaning and action |
| --- | --- |
| `end_turn` or a similar value | The turn is over. |
| `tool_use` | Add this response's `content` to the turn's `assistant` message, then handle client tools. Tool calls may also sit in earlier responses of the turn. |
| `refusal` | Leave the response's tool calls unexecuted. |
| `schema_enforcement_failed` | Rare. Throw the response away and run none of its tool calls. |
| `model_context_window_exceeded` | Handle it as a response that came without a token. |
| `max_tokens`, `server_timeout`, `pause_turn` | `stop_details.resumption` holds some other type, for example `unavailable`. |

**Keep the order.** In the event above, `max_tokens` appears next to a usable token, and in the last table row it appears without one. The stop reason alone therefore can't tell you whether resuming is possible.